**Q: We already have MCP servers hooked up to Claude. What do we actually gain by writing skills on top of them?**

Anthropic's December 2025 article on skills and Model Context Protocol (MCP) servers names three benefits of combining the two.

The first is clear discovery: the skill encodes institutional knowledge about which sources matter for which tasks, so Claude stops guessing where to look. The second is reliable orchestration: the skill defines the sequence of a multi-step workflow explicitly, which makes it predictable. Without one, the article says, Claude might pull data and format it before checking whether it has everything. The third is consistent performance: the skill defines what "done" looks like for a team, covering structure, level of detail and tone for the audience.